**Q: I'm new to this and a little nervous about approving the wrong thing. My understanding is that a key fix approved in `data-consolidate` can be reversed later. Is that correct?**

Yes, that understanding holds. The `data-consolidate` skill in Anthropic's Claude for Manufacturing plugin compares keys in their normalized form but stores the originals exactly as the source printed them. Once approved fixes are applied, the skill has Claude list in its reply each mismatch class that it applied, with the count for that class. The reply also notes that the verbatim values are kept in the dataset's `_verbatim` columns, so that any of the applied fixes can be undone.